Matching a protocol to a samplesheet value works as follows, by the mapping in the nextflow-development skill of Anthropic's Bio-Research plugin:

- Ligation-based protocols take `reverse`.
- TruSeq Stranded and dUTP protocols take `forward`.
- Non-stranded protocols take `unstranded`.

A fourth option, `auto`, lets the value be inferred from the data, and it is the one the skill's reference recommends. Whichever of the four is chosen goes into the `strandedness` column of the CSV samplesheet for nf-core/rnaseq, which the reference covers at version 3.22.2.